The lead engineer at a small software studio is leaving next month. She is the one who knows what a good code review checks, and the founder worries that this judgment will leave with her.

Writing it into a skill addresses that worry. A skill is a set of reusable instructions that teaches Claude how to do something. Anthropic's December 19, 2025 article, "Extending Claude's capabilities with skills and MCP servers," recommends skills for domain expertise that a team wants to capture and share, naming research methodologies, code review standards and writing guidelines as examples. It also recommends them for workflows that should survive when team members leave, because institutional knowledge gets encoded in reusable instructions.

The founder can ask the engineer to record her review standards as a skill before she goes. The studio's writing guidelines could be captured and shared in the same way.